Complaints about a sluggish Claude API product can mean several things: the response starts late, usable output appears late, the response completes late, or tokens arrive slowly once it has begun. Those correspond to time to first token, time to first visible output, time to finish and output speed in tokens per second. The four measures identify where a wait comes from, while the overall judgment is made per completed task, on the wait users really experience.